**Reaching Hugging Face Hub information and Gradio apps from Claude**

Someone who wants Claude to draw on Hugging Face Hub information, or to reach thousands of Gradio AI applications, can get both from a single Claude marketplace entry. Its description states that it "Provides access to Hugging Face Hub information and Gradio AI Applications." Clicking "Add to Claude" on the page is the way to add it. That entry is the Hugging Face listing, found at claude.com/marketplace/plugins/hugging-face.